Before figures go into a board slide, Lena, a controller, traces each one back to the statement it came from. Summaries that give bare numbers cost her hours, and she also needs to know what a document leaves out.

She can look to the Claude Cookbook recipe "Using Haiku as a sub-agent" (published March 13, 2024), in which Claude Haiku 5.5 sub-agents, the model calls doing extraction, read Apple's earnings PDFs as page images. In the sample output, the sub-agent for Q1 FY2023 put a source line under its net sales tables, citing statements such as "Condensed Consolidated Statements of Operations (Unaudited)". It flagged gaps as well: the filing or release date was not explicitly stated, and the document did not include Q4 FY2023 or full-year figures. Lena can use lines like these to check each table against the named statement and to see which other documents she needs.